**Recipe: a small PHP helper class for Managed Agents session files**

Wrapping the file calls of Claude Managed Agents (beta) in one class keeps their irregularities in a single place. A *resource* here is something attached to a session, and the PHP SDK lets you add, list and delete resources while the session is open.

```php
use Anthropic\Client;

final class SessionFiles
{
    public function __construct(private Client $client, private string $sessionId) {}

    public function attach(string $fileId): string
    {
        $resource = $this->client->beta->sessions->resources->add(
            $this->sessionId,
            type: 'file',
            fileID: $fileId,
        );
        return $resource->id; // "sesrsc_01ABC..."
    }

    public function resourceIds(): array
    {
        $ids = [];
        foreach ($this->client->beta->sessions->resources->list($this->sessionId)->data as $entry) {
            if ($entry->type === 'memory_store') continue;
            $ids[] = $entry->id;
        }
        return $ids;
    }

    public function detach(string $resourceId): void
    {
        $this->client->beta->sessions->resources->delete($resourceId, sessionID: $this->sessionId);
    }

    public function saveFirst(string $path): void
    {
        $files = $this->client->beta->files->list(
            scopeID: $this->sessionId,
            betas: ['managed-agents-2026-04-01'],
        );
        $content = $this->client->beta->files->download($files->data[0]->id);
        file_put_contents($path, $content);
    }
}
```

`attach()` takes the ID of an uploaded file and returns the resource ID, which callers keep because `detach()` needs that `sesrsc_` value. The two methods also place the session differently: `add` and `list` receive it as the first positional argument, whereas `delete` leads with the resource and takes `sessionID:` by name.

The `continue` in `resourceIds()` exists because `memory_store` entries carry no `id` to read.

`saveFirst()` leaves the resources service and uses `$client->beta->files`. The `sesn_` session ID becomes `scopeID`, the `managed-agents-2026-04-01` beta is passed to `list`, and the download takes a file ID from that listing.